**How to analyze a pitch deck template before filling it in**

This procedure comes from the Content Mapping Reference (`slide-templates.md`) of the pitch-deck skill in Anthropic's anthropics/financial-services repository. It directs Claude to study a template's structure in three steps before any content goes in.

**Step 1: Find every content area.** Scan each slide for these elements:

- Title/header placeholders, where slide titles go
- Subtitle/definition areas, for secondary headers or definitions
- Content boxes, the main content areas, which may have label sidebars
- Table placeholders, set aside for tabular data
- Chart/visual areas, for charts, diagrams or images
- Metric callout boxes, which highlight key figures
- Footnote/source bars, at the bottom, for citations and notes
- A logo placeholder, usually in the top-right corner

**Step 2: Record the template's conventions.** Every template has a style of its own. Observe which colors it uses for headers, backgrounds and accents, and which fonts and sizes are already set. Check whether content boxes have sidebars, borders or shading. Note the bullet symbols, and look at how parallel sections are aligned.

**Step 3: Separate instruction areas from output areas.** Templates often carry built-in guidance, which takes three forms. Instruction boxes are colored boxes holding guidance text, often white text on a yellow background. Placeholder text appears in [brackets] and marks what to replace. Example content is sample material that shows the expected format.

The key distinction in this last step is one of purpose. An instruction box says what to do, and it should be reformatted or removed in the final output. An output area is where the deck's actual content goes.